Sales staff at a software reseller often have two or three addresses on one Google account: a full-name address, a short nickname, sometimes a regional one. Their administrator, Leon, is about to set up both Google sign-in and automatic account creation for Claude, and he wonders which address each part should carry.

When Claude uses Google Workspace for both SAML (the single sign-on) and SCIM (the automatic provisioning, available on Enterprise plans and eligible Console organizations), it is critical that both use `primaryEmail`. In practice, Leon sets Name ID to Basic Information > Primary email, maps Primary email to the app attribute email in the Claude SAML app, and maps `primaryEmail` to the Claude email field under Autoprovisioning. For each person who has aliases, he makes sure that their primary Google email matches what SCIM sends to Claude.